**The vidIQ Plugin for Claude: An Overview**

The vidIQ plugin is listed in the Claude plugin marketplace. Its listing gives it three purposes, all of which draw on live vidIQ creator intelligence: researching YouTube and short-form video, analyzing performance, and making stronger content decisions.

Seven named components come with the plugin:

1. `vidiq-channel-audit`
2. `vidiq-comment-insights`
3. `vidiq-competitor-watchlist`
4. `vidiq-get-started`
5. `vidiq-new-upload-review`
6. `vidiq-next-video-planner`
7. `vidiq-mcp-specialist`

Two of the seven name vidIQ MCP in their descriptions, and both help a user reach the right workflow.

The first is `vidiq-get-started`, which connects vidIQ MCP. It also checks channels and credits, troubleshoots errors, recovers jobs, and chooses a workflow. The listing recommends it for three kinds of situation: setup, checks on the connection or on capabilities, and problems with an account or a job.

The second is `vidiq-mcp-specialist`, which uses vidIQ MCP to research creator opportunities and channel performance. Beyond research, it routes a request to the workflow that suits it, handles media jobs, and handles account changes that are authorized.

The two descriptions meet at workflow selection and at jobs, but they differ in emphasis. For `vidiq-get-started`, the work centers on making the connection, checking it, and fixing what has gone wrong, including recovering jobs. For `vidiq-mcp-specialist`, the work is research, routing, media jobs, and authorized account changes.